**Claude Cowork glossary**

These terms describe parts of Claude Cowork, Anthropic's product for handing tasks to Claude.

**Built-in browser.** A browser that Claude opens in the Cowork side panel, instead of the user's own, whenever a task requires opening a site, reading a page or filling a form. It needs no installation and is kept separate from the user's browser, logins and tabs.

**Chunks.** The pieces into which Cowork splits a big project. They run together, which lets Claude research and organize while it drafts.

**Cookie import.** A way to stay signed in within the built-in browser, offered alongside signing in once for every session. On macOS it works from Chrome, Edge and Firefox. On Windows and Linux it works from Firefox.

**Plugin.** A single install that bundles tools, knowledge and workflows so that Claude acts as a specialist from day one. Plugins comprise skills, tools and sub-agents.

**Scheduled task.** A task set to run on a cadence of the user's choosing. Any cadence is allowed, and the task runs unattended. Cowork also keeps working after the user closes their laptop.

**Skills.** The plugin component that carries domain knowledge and best practices.

**Sub-agents.** Specialized agents within plugins, each handling specific tasks end-to-end.

**Tools.** The plugin component that connects Claude to tools the user already works with.